**Signing out, copying a response and stopping tasks in VS Code**

Three everyday actions gained controls in Claude Code for VS Code on September 18, 2026, in version 2.1.277. To halt a background shell or another running task, users got a Stop on each one in the agent map, reached by typing `/tasks`. To copy what Claude wrote, they got a Copy response button or `/copy`. To leave the account, they got a Sign out row in the panel menu or `/logout`.